Pulling historical detail, agent status history or historical queue reports from Zoom Contact Center means three different OAuth scopes, according to the granular scopes reference in the partner-built Zoom plugin for Claude. The detail report is the one whose scope name differs most from its endpoint name, since it uses the resource `engagement_report`. All three endpoints are in Legacy Reports:

```
List historical detail reports        contact_center:read:engagement_report:admin
List agent's status history reports   contact_center:read:agent_status_report:admin
List historical queue reports         contact_center:read:queue_report:admin
```